On its first authorization handshake with a protected MCP server, an MCP client looks first at the 401 response: a `scope` value in the initial `WWW-Authenticate` header takes precedence. When that value is missing, the client falls back to every scope listed under `scopes_supported` in the Protected Resource Metadata document, and when that field is undefined too, it leaves the `scope` parameter out. The 2026-07-28 Model Context Protocol specification recommends this order (SHOULD) for HTTP-based transports as its scope selection strategy.